A department head hears that some members' spending caps were lifted automatically and wants to find out whose. In her report, the relevant field is empty for most people.

The field is `items.auto_raise` in the `anthropic_beta_effective_spend_limits` data source of the Anthropic Terraform provider (public beta). It carries the `auto_raise` of the limit that the row's `spend_limit_id` identifies.

It is `null` unless two conditions both hold: the row's `source` is the member's own per-user limit (type `user`), and that limit has an automatic raise. A member whose limit has any other `source`, such as `organization` or `seat_tier`, shows `null`, and so does a member whose per-user limit has no automatic raise. The rows with a non-null `auto_raise` are the ones she is looking for.